**Reviewing a sandbox runtime session after an unattended run**

The sandbox runtime, `@anthropic-ai/sandbox-runtime`, is a beta research preview package that wraps the whole Claude Code process in operating system isolation. You launch Claude Code through it with:

```bash
srt claude
```

Its boundary does not remove the need for a check afterward. When Claude Code has run unattended inside the runtime, review the paths you kept writable. On Linux and WSL2, extend the review to anything the session created, because the runtime builds its deny list once at launch on those platforms and the list does not cover later additions.